A team behind a fitness-coaching app is moving from the Claude API to Claude Platform on AWS. The developer copies the old Terraform provider block, adds the AWS settings, and keeps the organization ID and login profile lines. The provider rejects the configuration.

With `platform = "aws"`, the Anthropic Terraform provider (`anthropics/anthropic`, in beta) refuses both `organization_id` and `profile`, so those two lines must be deleted. The provider uses the cloud's credentials instead of Claude API credentials, so Terraform has to run with AWS credentials available. Fewer resources are offered as well, and the team should check the Terraform provider docs for each resource type that it relies on.

All three points apply equally to `platform = "google_cloud"`, the setting for Claude Models on Google Cloud (Anthropic managed), where Google Cloud credentials are used.